**We run Workflow Builder for GoHighLevel and may add another MakeBox plugin for GoHighLevel later. Does each one need its own plan?**

It does not, going by the listing for Workflow Builder for GoHighLevel in the Claude marketplace. The listing says: "One MakeBox plan covers all the tools and all MakeBox plugins for GoHighLevel." A single MakeBox plan therefore applies to this plugin and to the other MakeBox plugins made for GoHighLevel. The tools it refers to are the MakeBox tools for GoHighLevel, which the listing puts at more than 700 actions for contacts, conversations, calendars, deals, invoices, emails, social posts, AI agents and more.